`not_applicable` in a file frame's `sensitivity_labels.type` leaves a label rule with nothing to go on. In the beta file checks of Inference hooks for Claude Enterprise, it marks uploads such as images and text files, kinds from which Anthropic doesn't read Microsoft Purview labels. The AI security server should choose allow or deny from the frame's other fields, and from the file's content if the organization sends it. The answer can be produced on purpose, for example by someone who puts a labeled file in a ZIP file.